Two business partners compare notes. One manages his postal mail through Claude and recommends it, and the other wonders whether she can do the same today and whether she would get every option that he has.

They are talking about LZ Virtual Mail, the Claude Marketplace listing for LegalZoom Virtual Mail, which digitizes business and personal post. The first condition is firm: a LegalZoom Virtual Mail account is required, so she needs one before using it in Claude. Her options may then differ from his, because some features depend on four things: the user's account, the plan, the verification status, and the actions available for each mail item. That last condition applies piece by piece, so an action such as scanning or shredding is offered for eligible items and not necessarily for everything in the mailbox.